**Some of our machines can't run Claude's virtual machine. I thought that meant no tasks at all in Claude Desktop on 3P. Is that still so?**

Not from Claude Desktop 20.3155.0 onward. In that version and later, users of Claude Desktop on third-party (3P) can run tasks, where Claude works with files and tools on the device, even when the device can't run the virtual machine. Two limits come with it. First, Claude has no way to run shell commands in those tasks. Second, it can't produce Word, Excel, PowerPoint or PDF files, and it writes Markdown, HTML or CSV files in their place. A user who needs shell commands or those document formats in tasks needs a device that runs the virtual machine.